cURL samples in the Claude Platform docs come in two authentication styles. Those that send `x-api-key` read a Developer API key from `ANTHROPIC_API_KEY`, just as the SDK and CLI samples do. Those built on CLI sign-in send this header:

```
Authorization: Bearer $(ant auth print-credentials --access-token)
```

To run them with your key, swap it for:

```
Authorization: Bearer $ANTHROPIC_API_KEY
```

When the key is scoped to the organization, every Claude API sample, whatever its style, must also name a workspace.